**Checking my mental model: when Claude Code's WebFetch reads a claude.ai artifact link, whether I get an artifact prompt depends on the session's network access. Correct?**

Correct for Claude Code 2.1.286, which made the WebFetch tool ask the same questions as the Artifact tool's read when it reads claude.ai artifact links. While the session's network access is on, there is no artifact prompt. While network access is off, you get one prompt per artifact. The release added one more rule about who may approve: a yes from auto mode no longer counts where only you, the user, can answer.